**Q: Which matter types and confidentiality levels does the privacy-legal intake offer?**

The matter-workspace skill in Anthropic's claude-for-legal repository has Claude read the plugin's practice profile for typical categories, and it lists seven for privacy-legal: PIA (processing activity), DPA review, DSAR, regulator inquiry, transfer-mechanism review, incident and other. PIA stands for privacy impact assessment, DPA for data processing agreement, and DSAR for data subject access request. Confidentiality has three levels, which are standard, heightened and clean-team. Heightened prompts extra care in cross-matter settings. Both choices are gathered during the intake interview that `/privacy-legal:matter-workspace new <slug>` runs when a matter is created.